**Preparing a PEM file for a tunnel upload**

Tobias, the only IT person at an architecture studio, keeps one bundle file holding several certificates followed by a private key. He is about to paste the whole file into the studio's existing script for its MCP tunnel.

The bundle doesn't meet the rules of Create Tunnel Certificate on the Claude Admin API (`POST /v1/organizations/tunnels/{tunnel_id}/certificates`). Its body parameter `ca_certificate_pem` is a string containing a PEM-encoded X.509 CA certificate. It must contain exactly one certificate and no private-key material, and it can be at most 8192 characters long.

Tobias copies out only the CA certificate and sends that:

```json
{"ca_certificate_pem": "<one PEM-encoded CA certificate>"}
```

The beta endpoint requires `anthropic-beta: mcp-tunnels-2026-05-19`. It is deprecated and will be removed after a migration window, with `/v1/tunnels` on the Claude API as its replacement.